A regional sales manager needs last quarter's numbers broken down a new way, and the analytics team says a fresh dashboard will take a while. Anthropic's December 9, 2025 article "How enterprises are building AI agents in 2026" describes how L'Oréal addressed this kind of wait with conversational analytics. According to Anthropic, L'Oréal achieved 99.9% accuracy on conversational analytics, which enabled 44,000 monthly users to query data directly instead of waiting for custom dashboards. Anthropic presented L'Oréal as its example from the retail sector, alongside cases from law, cybersecurity and healthcare, of organizations seeing gains from AI agents.